**Q: I get the idea of setting a minimum accuracy before choosing a Claude model, but I'd love to see actual arithmetic. Got a worked example?**

Claude Academy works one through with Meridian, a fictional engineering consultancy. Each month Meridian receives 50 project reports in Markdown, and one prompt extracts three fields from each: the project ID, the schedule status, and the top risk. When the model gets a report wrong, someone checks it by hand, which takes about 5 minutes. The engineers can absorb 5 of those checks a month. Since 5 of 50 is 10%, the accuracy floor (the share of cases a model must get right before shipping) is 90%. A task with costlier mistakes would need a higher floor.